A startup founder logged in from his terminal, ran his research chat happily at home, and then pushed it to a hosting platform. The deployed app answers with a 500 that names a variable.

That response is intentional in the Chat SDK × Claude Managed Agents quickstart (anthropics/claude-quickstarts). CLI credentials from `ant auth login` exist only on the developer's machine, so once the app leaves the local Node server, credentials travel as platform configuration. He sets three values as env vars or secrets on the platform:

```
ANTHROPIC_API_KEY
CLAUDE_AGENT_ID
CLAUDE_ENVIRONMENT_ID
```

A deployed host mounts `deployedApi()` for this reason. When configuration is absent, it returns a 500 naming the missing variable, instead of failing deep inside the SDK on the first call. The error tells him which value to add.